A secret that has been saved in a Claude Managed Agents (beta) vault credential cannot be read back through the API, because responses never include it. Code that expects to fetch a stored key from a credential record will not find it there. The sensitive, write-only treatment covers five fields: `secret_value`, `client_secret`, `refresh_token`, `access_token` and `token`.